**Can I open a colleague's pull request in its own Claude Code session?**

I'd like Claude Code to look at a teammate's PR without disturbing my checkout. Do I have to fetch the branch myself first? Some of our repos are on GitLab, if that matters.

There's no need to fetch the branch by hand. The `--worktree` flag, which starts Claude in a separate git working directory, accepts a reference to the change in any of three forms:

- the number with a `#` in front, in quotes
- a GitHub pull request URL
- a GitLab merge request URL, such as `https://gitlab.com/group/repo/-/merge_requests/123`

```bash
claude --worktree "#1234"
```

Claude Code pulls down the head commit of that change from `origin` and builds the worktree at `.claude/worktrees/pr-<number>`, here `.claude/worktrees/pr-1234`.